**Q: I added instructions and a bundle to a Slack channel that's shared between two of our workspaces, both on our one Claude organization. Claude Tag replies but ignores all of it. Why?**

Channel-level and workspace-level configuration doesn't apply in that kind of channel. When a Slack channel is shared across several workspaces that all belong to one Claude organization, Claude Tag works there only with the access and settings on the **Slack** page of the Claude Tag admin settings, which apply in every workspace. Bundles, access, instructions, and memory that you added to a workspace or to that channel are left out. Either add what the channel needs on the **Slack** page or work in a single-workspace channel.